Looking for an endpoint or SDK method that launches a dynamic workflow run in Claude Managed Agents (beta) turns up nothing, because starting a run is the agent's decision. The agent authors the workflow itself and judges whether the task calls for running it. What the client supplies is a description of the work, and optionally an explicit request for a run, and both travel in an ordinary `user.message`.